The platform team behind a hotel booking site builds two tools: a dashboard that shows which network ranges may reach their Claude Console organization, and a job that edits those ranges. They hope to reuse one Console Admin API key for both.

That key covers only the dashboard. For the Admin API's IP allowlist endpoints (beta, header `anthropic-beta: admin-ip-allowlist-2026-10-22`), a Claude Console organization can read the list with any of three credentials:

* An access token with the `org:admin` scope
* A Console Admin API key
* A personal key or service account key, provided that it isn't scoped to a workspace and its linked account has the admin role

Replacing the list is narrower: it requires an access token. The editing job, which calls `POST /v1/organizations/ip_allowlist`, therefore needs an access token, while the dashboard can keep its key.